While reading stored data from an integration with Claude Platform OAuth, you might find an identifier whose first characters are `ocon_`. That value points to the record that something has been linked to your app: either a customer's Claude organization or a person's Claude account. The record is called a connection. This definition belongs to Claude Platform OAuth only, and the service is in beta, so details can change.